The JWKS (JSON Web Key Set) holds the issuer's keys that Anthropic checks a JWT against during a Workload Identity Federation token exchange. The exchange returns `401 authentication_error` if fetching the JWKS fails, if the set is stale, or if the JWT's signing key is absent from it. The remedy depends on the issuer's JWKS mode. With `inline`, update the issuer so that it contains the rotated keys. With `discovery` or `explicit_url`, confirm that the JWKS endpoint can be reached on port 443.